Priyanka has just joined a platform team and is reviewing an internal script that manages certificates for the company's tunnels through the Claude API. Before she spends a week extending it, she wants to know whether the calls it makes are current.

The Claude API reference puts these calls in its beta organization endpoints, under MCP tunnels, on a page titled Tunnel Certificates. That page has four operations: create a tunnel certificate, list tunnel certificates, get one tunnel certificate, and archive one. Every one of the four is marked **Deprecated**.

Priyanka can therefore search the script for any path that begins like this:

```
/v1/organizations/tunnels/{tunnel_id}/certificates
```

All four operations share that prefix. Whether a matching line creates, lists, gets or archives a certificate, it calls a deprecated endpoint, and she can flag it as such in her review.